**Our CI merges skill improvements to `main` several times a day. Will a long-running Claude Managed Agents session pick them up as they land?**

It won't. A Managed Agents session (beta) looks for skills in a mounted GitHub repository exactly once, at session start. Whatever sits in the root `.claude/skills` directory at that moment is the set of repository skills the agent has, and commits pushed later are ignored while the session runs. To give the agent the newly merged versions, start a new session, which performs its own scan. Repository skills work only on cloud sandboxes. The platform loads them as agent instructions with no review step, so each merge to `.claude/skills/` deserves your own review first.